**Design note: fitting `oauth_exchange` to an existing token endpoint**

Our self-hosted Claude Managed Agents servers run on Kubernetes and reach a model gateway that wants short-lived tokens. We use the `oauth_exchange` supplier, in which a callback that we build returns an assertion (a signed statement) and the server redeems it at an OAuth token endpoint.

**Exchange request.** Left at its defaults, the server gives the endpoint just `grant_type` and the assertion. The `exchange` block accepts `client_id`, `scope`, `params`, and `auth` for endpoints that need extra input, and we will try those first. The fallback design removes `exchange`: our callback performs the token request itself and returns the access token in `assertion`, which the server passes to the gateway.

**Callback input.** The server sends a `POST` whose JSON body has these fields:

| Field | Contents |
| --- | --- |
| `version` | `1` |
| `purpose` | `"inference"` |
| `session` | `id`, `agent_id`, `environment_id` |
| `principal` | `issuer`, `subject` |
| `request_id` | A value such as `req_011CSHoEeqs5C35K2UUqR7Fy` |

Our handler must tolerate additional fields by ignoring any that it doesn't know.

**Expiry information.** We need either `expires_in` in the token endpoint's reply or an `exp` claim in the token. A token with neither is still sent to the gateway, but the server won't store it, which means a fresh token request for each model call.

**Files.** The client certificate, its key, and any client secret go into one Kubernetes Secret, whose name we set in the chart value `server.extensionFiles.secretName`. The settings `cert_file`, `key_file`, and `secret_file` then refer to paths beneath `/run/cma-server/extension-files/`.